Session event history in Claude Managed Agents (beta) is where an API key persists if you put it in the system prompt or in a user message. Do not use either as a workaround for credential handling. Store the key in a vault, whose credentials are never placed in the sandbox. When vault credentials don't fit, register a custom tool, so that your orchestrator holds the key and executes the call.